Two low-level tricks live inside a playlist-description service: callbacks on its custom HTTP client that note every request and response, and a few direct calls that ask for the bare HTTP response. Its developer is checking both before adopting the `anthropic` Python SDK 1.x.

Both now deal in `httpx2`, the API-compatible fork that replaced `httpx` inside the SDK. Event hooks on a custom `http_client` receive `httpx2` `request` and `response` arguments. On the low-level `client.get/post/...` methods, the form `cast_to=httpx.Response` becomes `cast_to=httpx2.Response`. Attributes match those in `httpx`, so the hook bodies stay as written and the type names change:

```python
import httpx2

def note_request(request: httpx2.Request) -> None:
    ...

def note_response(response: httpx2.Response) -> None:
    ...
```

Any `isinstance` check inside those hooks needs the `httpx2` class as well.